**Q: In `tags.claude_project[cost_code]`, I swapped `claude_project` for my project's name and typed the tag as "Cost code". What did I get wrong?**

Both edits. In the Usage and Cost Analytics API's beta reports by project tag (Claude Enterprise only), the group-by value follows the pattern `tags.claude_project[<tag key>]`. The `claude_project` part is literal and stays as written. Only the key in brackets is yours to change.

To work out the key, open the tags page under **Organization settings** in claude.ai and take the tag's name. Lowercase it and put an underscore wherever there is a space. **Cost code** becomes `cost_code`, so the correct value is `tags.claude_project[cost_code]`. A breakdown per project comes from a separate group-by value, `claude_project_id`.